**Missing a model you had come to value**

A night-shift security guard passed quiet hours talking through history books with one particular Claude model. Its retirement has left her more disappointed than she expected, and she feels slightly foolish about it.

Anthropic acknowledges this reaction. It recognizes that losing access to a Claude model comes with costs to many users, particularly people who have come to value a specific model's unique character or capabilities on a personal level. Anthropic aims to provide such users with resources, tools and guidance that minimize these costs and make transitions between models as smooth and seamless as possible.

Its guidance gives her concrete options. She can enable memory, allow Claude to search past chats, or create a project with custom instructions and context. She can also ask Claude to review the conversations she most appreciated and craft instructions for itself from them.